**Install commands for the PHP and Ruby Anthropic SDKs before turning on OpenTelemetry?**

*I maintain a PHP storefront and a Ruby back office, and both should trace their Claude requests.*

For PHP, one Composer command installs the Anthropic SDK together with Guzzle 7:

```bash
composer require "anthropic-ai/sdk" "guzzlehttp/guzzle:^7"
```

For Ruby, open the `Gemfile` first, because the command depends on it. When `anthropic` is already listed there, update the gem:

```bash
bundle update anthropic
```

When it isn't listed yet, add it:

```bash
bundle add anthropic
```

In both languages the goal is the same: OpenTelemetry tracing starts from the latest version of the Anthropic SDK. If either application doesn't use the OpenTelemetry SDK yet, that is a further install on top of these commands.